Luis writes the deployment scripts for a podcast studio, and he needs to tell whether its Zoom listening process was stopped on purpose or failed while starting up. The complete RTMS (Real-Time Media Streams) bot in the Zoom plugin, from Anthropic's knowledge-work-plugins repository, uses a different exit code for each case. On the `SIGINT` interrupt signal it shuts down gracefully: `rtms.cleanup()` closes the signaling and media WebSockets, and the process exits with 0.

```javascript
process.on('SIGINT', () => {
    console.log('[RTMS] Shutting down...');
    rtms.cleanup();
    process.exit(0);
});
```

An error during setup, such as a failed first connection, reaches the `catch` block of `main()`, which logs an ABORT message and exits with 1:

```javascript
} catch (error) {
    console.error('[RTMS] ABORT:', error.message);
    process.exit(1);
}
```

Here `rtms` is the bot's `ResilientRTMSConnection` object. Luis can check the exit code and read the ABORT line for the cause.